An instructional coach wants her lunchtime study group to work through an AI course a piece at a time, so she needs to know how the material divides before she sets dates.

The Claude Academy course "AI Fluency for pK–12 educators" has four parts:

- "Introduction and AI Fluency framework" has 3 lessons on the four competencies: Delegation, Description, Discernment and Diligence.
- "How AI works" has 1 lesson on what today's AI can and can't do reliably.
- "Using AI responsibly" has 3 lessons on producing high-quality outputs and working ethically.
- "Putting it all together" has 1 lesson that applies the whole framework to a real task.

That makes eight lessons in about 3 hours. She could assign one lesson per meeting, or hold four meetings and give the two three-lesson parts more time.